**The `midnight.json` theme example in Claude Code**

`~/.claude/themes/midnight.json` is a sample Claude Code custom theme that overrides color tokens from several groups in one file. It starts from the built-in `dark` preset and changes five tokens: `claude` for the brand accent, `planMode` for the plan mode border, `diffAdded` and `diffRemoved` for diff backgrounds, and `userMessageBackground` for the message background.

```json
{
  "name": "Midnight",
  "base": "dark",
  "overrides": {
    "claude": "#a78bfa",
    "planMode": "#38bdf8",
    "diffAdded": "#14532d",
    "diffRemoved": "#7f1d1d",
    "userMessageBackground": "#1e1b4b"
  }
}
```

Tokens left out of `overrides` keep the values of the `dark` preset.